While the Claude API is busy compiling schemas, it may turn away a structured outputs request that carries a JSON output schema. The model has not started at that point, since compilation precedes Claude's run. Sending the request again at a later time is the fix. The status code is 529, and the error type is `overloaded_error`.